Someone outside Anthropic who wants to report a problem or submit a change to the DevRel team's playground of Claude Code setups, skills and demos should know that the issue or pull request might be closed unreviewed. The maintainers' wording is "We're not accepting outside contributions yet." That notice belongs to the GitHub repository anthropics/claude-code-playground.